**Q: What is the Zoom Video SDK command channel for?**

The command channel lets participants in a Zoom Video SDK session exchange custom data with each other. The Windows example in the Zoom plugin from Anthropic's knowledge-work-plugins repository lists four use cases for it: application-specific signaling, game state synchronization, custom control messages and real-time collaboration data. In that example a command is a text string that the application defines and interprets itself, such as `ping`, or a string that begins with `action:` followed by an action name. A command can go to every participant or to a single one.